**Drafting a credit memo without re-explaining the deal**

Once the spread is signed off, an underwriter does not have to restate the deal to get a memo draft from Claude. Asking it to "draft the credit summary and the exceptions section" works, since the changed ratios and the exceptions chosen for committee are already in context. The reason is the Excel-to-Word handoff: the conversation held in Claude for Excel carries into Claude for Word. The earlier step differs, because Claude for Excel starts fresh and needs a pasted brief.